**Telling a Claude Tag channel's own setting from an inherited one**

Whether a Slack channel's Claude Tag setting is its own or inherited is decided by where the value comes from, not by a null check. The beta Claude Tag API reports that origin as a settings level for every value, both in the default response and in one made with `include_inherited=true`. The field that carries it is `sources`, returned alongside `settings` by Get Slack Channel:

```
GET /v1/organizations/claude_tag/slack_channels/{id}
```